When a Claude Managed Agents (beta) session runs as a multiagent session, a developer may want to follow each subagent's events separately. The API exposes these per-subagent event streams as session threads. To find out which threads a session has, send `GET /v1/sessions/{session_id}/threads`, which responds with a paginated list; the operation is named ListThreads. That same path is the prefix for the other thread endpoints, such as those that retrieve or archive a single thread.